To have Claude always follow the permission policy in Claude Desktop on 3P (third-party mode), an administrator takes the bypass permissions mode away. The removal covers Code sessions as well as tasks. It has to be turned on deliberately, because the boolean setting that does it is off by default. That managed-configuration key, supported since version 1.46388.1, is `disableBypassPermissionsMode`.